A Claude connector, the link between Claude and an outside app or service, is used by sending a chat message that needs the service. Its toggle must be on in that conversation. With a calendar connector, the message might be "What's on my calendar tomorrow afternoon?" With an issue tracker, it might be "Summarize the open issues assigned to me." In each case the request is for something that the connected service holds.